# Troubleshooting `forward_user_identity` in the Claude apps gateway

`forward_user_identity: true` is a `gateway.yaml` upstream option that makes the Claude apps gateway tell a proxy you run which developer sent each request.

**The proxy sees `x-claude-gateway-user-id` but no email.** The token from your identity provider (IdP) carried no email, so the gateway left out `x-litellm-end-user-id` and `x-claude-gateway-user-email`. When the IdP stores the email under a different claim, set `oidc.email_claim` to that claim.

**A developer over the proxy's per-user limit still gets answers.** Their request failed over to the next upstream. The gateway returns the proxy's `429` to the developer as-is only when the request carried the developer's email. Without the email headers, a `429` counts as upstream capacity and fails over. Check the gateway server's version too, because before v2.1.267 every `429` failed over. Responses other than `429` follow the ordinary failover rules.

**`x-claude-code-session-id` never arrives.** This is expected. Claude Code sends `x-claude-code-*` headers, but the gateway passes them to no upstream. Group requests by developer with the identity headers instead.

**The gateway exits at startup with `Unrecognized key(s) in object: 'forward_user_identity'`.** The option was set on an Amazon Bedrock upstream, which doesn't accept it. If your proxy sits in front of Bedrock, list the proxy as a `provider: anthropic` upstream. That upstream receives the Anthropic Messages format, so the proxy has to translate requests for Bedrock.